Lucía is reviewing a junior colleague's pull request. The colleague's agent tool sends a web request and immediately uses whatever comes back, with no handling for a slow or failing server. She wants a short pattern to suggest in her review comment.

The Claude Agent SDK workshop has one for a Python `@tool` handler that is backed by HTTP:

```python
try:
    resp = await client.get(...)
    resp.raise_for_status()
except httpx.HTTPError as e:
    return _text_result(f"Search failed: {e}. Try a different query.")
```

Here `client` is an `httpx.AsyncClient`. The request and the `resp.raise_for_status()` check both sit inside the `try` block, and the `except` clause catches `httpx.HTTPError`. The handler then returns the failure as text through the workshop helper `_text_result(...)`. Lucía explains the reason in her comment: the agent can continue working from a returned error message, whereas an uncaught exception crashes it.